**Checking my understanding of the Zoom Video SDK for Web: one event reports whether my own camera capture is running, and a separate one reports resolution changes. Is that correct?**

Yes. `video-capturing-change` fires when the local video capture state changes, and `video-dimension-change` fires when the video resolution changes. Both belong to the Video category in the event-handling guide of the partner-built Zoom plugin in Anthropic's knowledge-work-plugins repository. The capture event's `state` is `'Started'`, `'Stopped'` or `'Failed'`, while the dimension event's payload has `width`, `height` and `type`.

```javascript
client.on('video-capturing-change', (payload) => {
  console.log('Video capture:', payload.state);
});

client.on('video-dimension-change', (payload) => {
  const { width, height, type } = payload;
  console.log('Video dimension:', width, 'x', height, type);
});
```